Suppose a Go application calling the Claude API must have a person confirm a tool call before it runs, or wants its own logging, or should execute a tool only under certain conditions. The SDK's beta tool runner, which automates the loop, is the recommended choice in general. These three cases are the ones that call for writing a manual loop.